The Sentry triage quickstart for Claude Managed Agents lists three symptoms of a Sentry organization rejecting its user-bound OAuth token. One is `mcp_authentication_failed_error` on the session. Another is a 403 from Sentry inside the MCP tool results. The third is an `invalid` verdict from the `mcp-oauth-validate` probe, which `oauth_setup.py` runs right after it saves the credential.